"Request failed" is the only message a parking app's background worker ever logs when it pulls Claude organization records, so the on-call developer can't tell one failure from another. She wants to know which status codes deserve their own branch.

Common error responses from the Compliance API are 400, 401, 403, 404, 409, 429, and 5xx, and the Compliance API error guide gives the cause and fix for each. Logging the status and response body is the first step. A 400 `invalid_request_error` comes from every endpoint when `anthropic-version` is empty or isn't an available version, and from some endpoints when the header is missing. A 429 means Too Many Requests: all `/v1/compliance/*` endpoints share 600 requests per minute per parent organization (per organization for standalone Claude Console organizations), and remote session endpoints carry a second request budget on top.